A landscaping company's eight-post campaign is half designed when Canva refuses more requests for the second time that afternoon. The owner needs to decide whether to finish today.

Anthropic's small-business plugin covers this case in the canva-creator skill. On a second `RATE_LIMIT_EXCEEDED` in a session, or on any `quota_exceeded` or daily-cap error, Claude stops generating immediately and does not retry. It reports which posts are done and which remain, then offers three options:

1. Switch to 1 candidate per remaining row, which finishes now.
2. Pause the campaign and resume in 60 minutes, when quota refills.
3. Stop generation, work with the existing designs, and move on to captions.

The skill has Claude wait for the owner's choice and tells it not to loop on retry.